**Using full JSON Schema 2020-12 in MCP**

Any JSON Schema 2020-12 keyword became permissible in Model Context Protocol (MCP) input and output schemas with the specification revision of 2026-07-28, and structured content stopped being restricted to a subset of JSON values. Implementers still have constraints to observe, because SEP-2106 also introduced `$ref` resolution requirements and resource bounds on composition keywords. The schema fields affected are `outputSchema` and `inputSchema`; the field that accepts any JSON value is `structuredContent`.